A veterinary clinic's appointment bot and its symptom-intake form share one request template, which says nothing about reasoning. The bot runs on Claude Sonnet 4.6 and the form on Claude Sonnet 5, and only the form's responses ever show signs of deliberation.

The cause is a per-model default in the Messages API. With no `thinking` field, Claude Opus 4.8, Opus 4.7, Opus 4.6, Sonnet 4.6, Opus 4.5, and Haiku 4.5 keep thinking off. Claude Fable 5.2, Mythos 5.2, Opus 5.6, Sonnet 5.6, Opus 5.5, Sonnet 5.5, Haiku 5.5, Fable 5.1, Mythos 5.1, Fable 5, Mythos 5, Mythos Preview, Opus 5, and Sonnet 5 use adaptive thinking, in which Claude determines whether and how much to think.

To have Sonnet 4.6 think adaptively as well, add the field to the template:

```json
"thinking": {"type": "adaptive"}
```